**I wrote my skill's `description` as a YAML list of bullet points. Will the Claude plugin directory accept that?**

It won't. Each skill, command, and agent file in the plugin needs valid YAML front matter, and `description` must be a single text value rather than a list. The result depends on what's wrong:

- Front matter that doesn't parse blocks the plugin.
- A `description` that isn't text, such as your list, blocks the plugin.
- A file with no front matter gets a warning.
- Front matter with no `description` gets a warning.

Rewrite the bullets as one string:

```yaml
---
description: Drafts release notes from a list of changes.
---
```